`--runs 1` and the `--case` filter are the two `claude plugin eval` options to reach for when a Claude Code plugin eval suite needs to stay under a usage limit or rate limit. After runs fail with such an error, wait for the limit to reset and then re-run the suite, adding either option if needed:

```bash
claude plugin eval . --runs 1
```

Every eval run and every judge grader is a real model call, counted against your plan's usage or your API bill.